**A conversation between two engineers about a slow Claude support bot**

**Priya:** Our Claude chatbot works, but replies drag and the bill keeps climbing. We have already tuned the prompt. What is left?

**Marco:** For complex scenarios, common strategies beyond standard prompt engineering and guardrail work include Retrieval Augmented Generation, or RAG, to reduce long context latency, tool use to integrate real-time data, and stronger input and output guardrails. How much context do you send?

**Priya:** All of it. Every help article goes into every request.

**Marco:** Then RAG is the one to look at. Including all static and dynamic context in the prompt can mean high costs and slower responses, and you can reach the context window limit as well.

**Priya:** How does RAG pick what to send?

**Marco:** It relies on embedding models, for example those from Voyage AI by MongoDB. They turn your information into vector representations, which lets the system dynamically retrieve what is relevant to the current query instead of packing all possible context into each prompt. The result is a more scalable and responsive system.

**Priya:** Does a smaller prompt cost us accuracy?

**Marco:** For support use cases with extensive context requirements, RAG has been shown to raise accuracy while reducing both response times and API costs. That condition describes your setup.

**Priya:** And how do we know the rebuilt bot is ready for customers?

**Marco:** You evaluate it through a systematic process that combines quantitative and qualitative methods. Build a strong empirical evaluation on the success criteria you defined, because that evaluation is what allows you to optimize the prompts. Prompting often needs testing and optimization before it is production ready.